A data analyst at a bike-share company writes Python jobs that summarize rider feedback. Her company buys AI services through AWS, and she needs a minimal script that sends text to Claude and prints the answer.

The Python SDK's `AnthropicBedrockMantle` client calls Claude in Amazon Bedrock, which serves the Messages API on the `bedrock-mantle` endpoint. After running `pip install -U "anthropic[bedrock]"`, she starts with a test message:

```python
from anthropic import AnthropicBedrockMantle

client = AnthropicBedrockMantle(aws_region="us-east-1")

message = client.messages.create(
    model="anthropic.claude-opus-5-5",
    max_tokens=1024,
    messages=[{"role": "user", "content": "Hello, Claude"}],
)

print(next(block.text for block in message.content if block.type == "text"))
```

The `aws_region` argument selects the region. The reply arrives as content blocks in `message.content`, and the last line prints the first block whose `type` is `"text"`. No credentials are passed here, so the client uses `AWS_BEARER_TOKEN_BEDROCK` if set, and otherwise its AWS credential chain.